Page Down is a handy fallback in Claude desktop automation. Some applications don't react when Claude tries to move the view, and a keyboard alternative like that key can help in such cases. Where the application does respond, Claude can move up, down, left, or right by a specified amount. The action providing that directional movement is the scroll action of the computer use tool.